An online auction house asks two things about the lot-description instructions and scripts that Claude uses: are the files being released the ones that were inspected, and where did each change come from? So far the only evidence is a chat message saying "looks good."

For enterprise Agent Skills, directories that contain `SKILL.md` and any bundled files, each question has its own control. The first is checksums. The team computes a checksum of the Skill once it has been reviewed and verifies it at deployment time, so a file altered after review shows up as a mismatch. The second is signed commits in the Git repository that stores the Skills, which ensure provenance.

A changed Skill counts as a new deployment requiring full security review, so any edit made after sign-off leads to another review and a fresh checksum.